The platform group at an online furniture retailer is tidying a sprawling Terraform repository. They want to relabel some Claude resources in the code, hand one workspace to another team, and guard the production workspace against a bad plan. Nothing live should be archived along the way.

Three Terraform constructs cover these jobs with the Anthropic Terraform provider:

* A `moved` block changes a resource's address, the name by which the configuration refers to it. This handles the relabelling.
* A `removed` block containing `lifecycle { destroy = false }` makes Terraform stop managing a resource without archiving it. This suits the workspace being handed over.
* `lifecycle { prevent_destroy = true }` belongs on any resource that a mistaken plan must never archive, such as the production workspace.